Dog owners type grooming questions into a pet salon's booking app, and its Go backend sends matching care notes to the Claude API as `search_result` blocks, which carry retrieved text that Claude can cite. Citations are enabled on those blocks. The developer wants to show which note backs each part of the reply and has started matching the answer's sentences against the notes by hand.

The response already carries this information. In the Anthropic Go SDK, cited text comes back on the `Citations` field of each `TextBlock`. Because it is attached per text block, the code reads it inside the loop over `response.Content`, next to the text that it belongs with:

```go
for _, block := range response.Content {
    switch variant := block.AsAny().(type) {
    case anthropic.TextBlock:
        fmt.Println(variant.Text)
        fmt.Printf("%+v\n", variant.Citations)
    }
}
```

Here `response` is the value returned by `client.Messages.New`.